Deleting and reinstalling the workspace was Cowork's earlier response on Windows PCs where the September 8, 2026 Windows update blocked access to files. That response was replaced by a message identifying the Windows update as the reason, although file access stayed broken until Microsoft's fix, which resolved the issue on September 14, 2026. The switch to naming the cause shipped in Claude Desktop v1.52386.0 on 2026-09-10.